A developer debugging a research assistant built on Claude Managed Agents wants to see only the spans from one line of work inside a session. Filtering on the session gives her everything at once, and some spans seem to lack any finer label.

The finer label is the OpenTelemetry attribute `gen_ai.conversation.id`. On Managed Agents session spans, this string holds the ID of the session thread that the span belongs to, so filtering on it isolates one thread.

Two kinds of span don't have it. Anthropic SDK spans with no thread omit it, unless she sets the SDK's conversation ID option (`conversation_id`, or `conversationId` in TypeScript, Java and PHP). Claude API spans for Sessions API requests also omit it, except for requests made to one thread. Her filter will therefore leave those spans out.